Luis inherited an MCP app for a bike-rental company, and the previous developer labeled its tools inconsistently. One is called `FindNearbyBikes`, and another runs to a full sentence of seventy characters. He plans to submit the app to the Claude connector directory and wants to know what format reviewers expect.

The `build-mcp-app` skill in the `mcp-server-dev` plugin (anthropics/claude-plugins-official) has a directory checklist with a rule on tool names: at most 64 characters, written in snake case or kebab case. Snake case joins words with underscores, and kebab case joins them with hyphens. The checklist counts each of its items as a hard review criterion, so both old names have to change. Luis shortens the long one below the limit and picks one of these forms for the other:

```
find_nearby_bikes
find-nearby-bikes
```